# Planning memo: an operations dashboard bot and its model options

**Proposal.** The bot answers questions about a web service. It needs a metrics tool that renders charts and a browser tool that takes screenshots, and the two tools live on separate remote Model Context Protocol (MCP) servers.

**Mechanism.** Claude Platform's MCP connector, currently in beta, connects the Messages API straight to remote MCP servers. The team can hand Claude these tools without building an MCP client.

**Fit with the requirements.** Two capabilities matter here. A single Messages API request can connect to multiple MCP servers, so the metrics server and the browser server can be attached together. The connector can also get images from MCP tools, which covers both the charts and the screenshots.

**Model options.** The bot must run on a model that the connector supports. The complete set, grouped by version number, is:

| Version group | Supported model IDs |
| --- | --- |
| 5-6 | `claude-opus-5-6`, `claude-sonnet-5-6` |
| 5-5 | `claude-opus-5-5`, `claude-sonnet-5-5`, `claude-haiku-5-5` |
| 5-2 | `claude-fable-5-2`, `claude-mythos-5-2` |
| 5-1 | `claude-fable-5-1`, `claude-mythos-5-1` |
| 5 | `claude-fable-5`, `claude-mythos-5`, `claude-opus-5`, `claude-sonnet-5` |
| 4-6 to 4-8 | `claude-opus-4-8`, `claude-opus-4-7`, `claude-opus-4-6`, `claude-sonnet-4-6` |
| 4-5 | `claude-opus-4-5-20251101`, `claude-haiku-4-5-20251001` |
| Preview | `claude-mythos-preview` |

**Decision.** The first build uses `claude-opus-5-6` with both servers attached to each request.